**Odd one: an agent on our self-hosted Claude Managed Agents server kicked off a background workflow run, and nobody's prompt mentioned workflows. Is that expected? Which agents can do this?**

It is expected. Look at the agent's multiagent type. Any agent whose type is `multiagent_20261001` has dynamic workflows (beta) unless its definition turns them off. Dynamic workflows are the feature where an agent writes a script that starts many agents and combines their results, and the server executes it as a workflow run.

An agent that has workflows can start a run without being asked, so no explicit request in the prompt is needed. If this agent shouldn't do that, have its owner turn workflows off in the agent's workflow settings.